The first bike shop to try a repair-ticket assistant agrees to pay for its own Claude usage, yet the connection never completes. The server log shows `unauthorized_client` at the moment the back end trades the approval code.

In Linked billing, a beta feature of Claude Platform in which customers pay for Claude usage through their own Claude organization, linking ends when the back end exchanges a one-time code for a connection to the customer's organization. That exchange fails with `unauthorized_client` if the app has no default workspace.

The fix is in the Claude Console. On the app's **Client authentication** tab, under the saved operator service account, click **Choose workspace**, select one, and click **Save**. The refusal leaves the code unspent, so the developer can send that same code again, provided its 5 minutes haven't run out.